A family historian is turning a folder of old letters and interview notes into a readable narrative on her Mac. She wonders whether Claude could tidy the prose while working from a version where the relatives' names are swapped out, and whether she would then have to type every name back in by hand.

Deid, a plugin in the Claude plugin marketplace, is built for this. Claude receives the document's text with names and other personal information replaced by placeholders, meaning stand-in text where the real details were. That substitution is done on her own computer. When Claude's answer comes back, Deid restores the original information into it, also on her computer, so the names return without retyping. One condition applies: the plugin requires the Deid application on a Mac. The listing at claude.com/marketplace/plugins/deid has an "Add to Claude" button.